Ingrid develops on a Mac, and her colleagues use Linux. Her local tool caches results in memory and writes them to disk on exit, so she needs to know what Claude Code sends when it lets the tool go and how long the write may take.

The tool is a stdio MCP server, meaning a Model Context Protocol server that runs as a local process. On macOS and Linux, Claude Code stops it in up to three steps when disconnecting, such as at session end:

1. It sends `SIGINT`.
2. If the process is still running 100 milliseconds later, it sends `SIGTERM`.
3. After a further 400 milliseconds, it sends `SIGKILL`.

Ingrid should start the write when the signal arrives and finish before the forced stop. Windows uses a different sequence that begins by closing the server's stdin.